**All our services are C# and PHP. I can't find a poller class for self-hosted Claude Managed Agents in either SDK. Am I searching for the wrong name?**

The name isn't the problem. `EnvironmentWorker` and the poller, the helpers that claim queued work and run tools in your sandbox, ship only in the Python, TypeScript and Go SDKs. C#, PHP, Java, Ruby and Rust lack them. Either write the worker in one of the three supported languages or run it with the `ant` CLI (`ant beta:worker poll`).

Two limits affect the choice. The `ant` CLI worker doesn't mount memory stores, so pick an SDK worker if sessions use them. And on Claude Models on Google Cloud (Anthropic managed), neither the CLI nor those SDK helpers are supported; there you write your own worker.